Incremental progress is the working pattern behind state tracking in Claude's latest models, such as Claude 4.6 and later, on long-horizon reasoning tasks (work that spans an extended session). Claude stays oriented by advancing steadily on a few things at a time instead of attempting everything at once. The capability shows most over multiple context windows or task iterations, where Claude works on a complex task, saves its state, and continues with a fresh context window.